**Worked example: the jacket, the coupon and the sales tax**

A shopper asks whether a store should apply a 25% discount or a $15 coupon first. A bare total would answer the question, but the shopper may also want to see the comparison behind it. The Claude API handles this with streaming thinking summaries: a summary of Claude's thinking is shown as it arrives, and the answer follows.

This Python SDK program sends the question to Claude Opus 5.6:

```python
import anthropic

client = anthropic.Anthropic()

prompt = (
    "A $120 jacket is 25% off, and I have a $15 coupon. "
    "Sales tax is 8%. Which should the store apply first for "
    "the lowest total, and what do I pay?"
)

with client.messages.stream(
    model="claude-opus-5-6",
    max_tokens=16000,
    thinking={"type": "adaptive", "display": "summarized"},
    messages=[{"role": "user", "content": prompt}],
) as stream:
    for event in stream:
        match event.type:
            case "content_block_start":
                print(f"\n[{event.content_block.type}]")
            case "content_block_delta":
                delta = event.delta
                match delta.type:
                    case "thinking_delta":
                        print(delta.thinking, end="", flush=True)
                    case "text_delta":
                        print(delta.text, end="", flush=True)
```

The value `"summarized"` in `display` is what requests the summary. Each time a block opens, the `content_block_start` case prints that block's type in brackets. The inner `match` then separates the two kinds of content: `thinking_delta` holds summary text in `delta.thinking`, and `text_delta` holds answer text in `delta.text`.

An illustrative run looks like this:

```text
[thinking]
Compare both orders. Discount first gives $75.00, and coupon first gives $78.75. Add 8% tax to the lower one.
[text]
**Apply the 25% discount first, then the $15 coupon.** You'll pay **$81.00**. ...
```

With Claude Opus 5.6, expect a pause before the summary prints, since this model delivers it after the reasoning ends.